The author of an inventory MCP server wrote thorough descriptions for her tools, then trimmed each one below 2,048 characters because the endings were being cut off. She wonders whether the deleted examples can go back in.

In the TypeScript Claude Agent SDK, two releases raised the limits, and which one applies depends on how the text reaches the model:

| Text | Version | Old limit | New limit |
|---|---|---|---|
| Tool descriptions loaded through tool search | 0.3.295 | 2,048 | 16,384 |
| Tool descriptions sent up front (default limit) | 0.3.296 | 2,048 | 4,096 |
| MCP server instructions (default limit) | 0.3.296 | 2,048 | 4,096 |

All figures are characters, and both changes included in-process SDK servers. On 0.3.296, staying within 4,096 characters fits a description under either route, while longer text up to 16,384 survives when loaded through tool search.